A sales enablement specialist opens newly generated guidelines and sees that the main messages show no numbers on how often reps use them or how well they work. She suspects something broke. The guideline template in Tribe AI's Brand Voice plugin for Claude Cowork makes those two fields conditional. Each key message pillar follows this format:

```
1. **[Pillar Name]**
   - Core idea: [one sentence]
   - When to use: [contexts]
   - Example phrasing: "[quote]"
   - Frequency in conversations: [X]% (if transcript data available)
   - Effectiveness: [High/Medium/Low] (if outcome data available)
```

Core idea, when to use and example phrasing carry no condition. The frequency percentage appears only if transcript data is available, and the High, Medium or Low effectiveness rating appears only if outcome data is available. If her team supplied documents alone, without transcripts or outcomes, both lines would be absent.